**Why all three artifact app settings may be off or locked**

If Install as app, App permissions, and Full access to the computer all begin switched off in Organization settings > Artifacts, the Claude organization may have customer-managed encryption keys (CMEK) or organization-wide zero data retention (ZDR), or be one of the K-12 organizations that start that way. If they can't be enabled at all, a HIPAA-ready configuration or hybrid deployment is a reason. Before enabling this beta, note that installed artifact apps fall outside zero data retention, both the organization-wide kind and the kind for Claude Code.